A support lead at a software consultancy gets a ticket: the client's Zoom calls succeed on the test setup and fail on the live one. The client has several setups and more than one Zoom account, and can't say where the failing credential came from. What should she ask?

The Token + Scope Playbook in the partner-built Zoom plugin (Anthropic's knowledge-work-plugins repository) notes that mixups happen when tokens are created from multiple environments (dev/stage/prod) or accounts. Its fifth and final step is to confirm the token's account and app by asking for three things:

- the app type, which is either Server-to-Server OAuth or User OAuth
- the account id, in human-readable form
- the exact endpoint being called

She puts those three questions in her reply to the client.